# Forum Answer: "Can I Switch Thinking Off on Claude Sonnet 5.6?"

**The question.** "My Java service tags support tickets with one of six labels through the Claude API. The task is trivial. I sent `ThinkingConfigDisabled` to Claude Sonnet 5.6 and got a 400, even at low effort. What am I missing?"

**The answer.** Nothing is wrong with your syntax. Thinking, the reasoning Claude does before replying, is always on for Claude Sonnet 5.6, Claude Opus 5.6 and Claude Opus 5.5. All three reject `ThinkingConfigDisabled` with a 400 whatever the effort level, and they reject a thinking budget too. You may be remembering Claude Opus 5, which does take `ThinkingConfigDisabled`, though only at effort `HIGH` or below; `XHIGH` and `MAX` produce a 400 there.

What you can change on Sonnet 5.6 is effort, the control for thinking depth. Delete the `.thinking(...)` call (sending `ThinkingConfigAdaptive` would be equivalent) and add this to your `MessageCreateParams` builder:

```java
import com.anthropic.models.messages.OutputConfig;

.outputConfig(OutputConfig.builder()
    .effort(OutputConfig.Effort.LOW)
    .build())
```

Watch the nesting. Autocomplete will not offer `.effort()` on `MessageCreateParams.Builder`, because no such method exists. Effort lives on the `OutputConfig` builder, and the finished `OutputConfig` goes into `.outputConfig(...)`.

There are five levels on `OutputConfig.Effort`:

1. `LOW`
2. `MEDIUM`
3. `HIGH`
4. `XHIGH`
5. `MAX`

For your labels, try `LOW` on a sample of tickets and step up a level if the tags come out wrong.